The MCP tunnel certificate requirements in Claude Enterprise govern certificates that you bring yourself. They set rules for your own certificate authority (CA) and, when you issue it, for the server certificate. Uploading the CA is not a complete test of those rules, because an upload can succeed without proving that the CA satisfies every one. For that reason, any server certificate that you issue from the CA should be checked as well.